# Five mistakes to avoid when replacing a Claude Enterprise MCP tunnel's CA

**1. Deleting a CA that you supplied.** Removing the stored certificate authority (CA) and rerunning the setup component suits only installs deployed without any certificate. Check first. In Helm values, `caSecret` signals your own CA and key, and `serverCertSecret` your own server certificate; either one calls for another procedure. On the Docker Compose `setup` service, `--register-ca` confirms a setup-created CA, `--ca-dir` points to a supplied CA and key, and a supplied server certificate shows no such flag. Where the procedure does apply, work in the cluster or on the Compose first host.

**2. Upgrading with the wrong values.** Before a setup-created CA is replaced on Helm, `values.yaml` (or the Argo CD Application) needs `tunnel.domain` set and `setup.skip` at anything but `true`. Under `certificates`, the only entry is `setupTokenSecret`, naming the `tunnel-setup` Secret that holds the setup token. Correct any value that differs.

**3. Moving on after setup failed.** Nothing visibly breaks, since the proxy serves its present certificate until expiry, and the daily renewal stays silent about the problem until 30 days before that date. Fix the error and run setup again.

**4. Revoking without proof.** The check that the stored CA signed the stored server certificate must print `OK`. With any other result, stop and revoke nothing.

**5. Restoring a removed install with a revoked CA.** A tunnel is limited to two CAs, and an install is sometimes removed to free a place. It returns by adding the cluster or adding each host, and never with a revoked CA. Hosts that have no first host left need new tokens, then a Docker Compose host set up with the same tunnel and routes, skipping **Create a tunnel and its tokens**.